# Self-test: Claude for Government behavior changes, autumn 2026

**1. A script asks the Compliance API for 90 days of activity and gets a successful response. Is the data complete?**
No. Release 2026.10.14.1 restricted results to the latest 30 days. Longer requests succeed but hold only events from that period.

**2. Which status and error type identify an oversized chat request?**
Status 413 with `request_too_large`, as of release 2026.10.14.1. Token-count requests over the single-request size limit get the same error. Its "Request too large" text advises beginning a new conversation or sending fewer or smaller attachments.

**3. Can a request with a long prompt use up more of a spend cap than the model's usual price suggests?**
Yes, where the model has a higher price for long prompts. Release 2026.10.07.1 applied that price when counting such requests toward usage limits and spend caps and when showing them on usage pages.

**4. A member is removed from a directory group mapped to a self-managed seat tier with no seat limit. Do they lose the tier?**
Not right away. Directory sync was changed in release 2026.09.29.1 so that the member holds on to the tier until an admin or another group's mapping moves them.

**5. How do a tenant's admins learn that Anthropic staff altered the tenant's registered domains?**
By email. The notice, introduced in release 2026.09.24.1, shows the domain list before and after the change.